**Using AWS credentials to list managed agents**

AWS credentials, rather than a bearer token, authenticate the curl call below. The `--aws-sigv4` option signs it for the service `aws-external-anthropic`, `--user` supplies the key pair, and two extra headers carry `$AWS_SESSION_TOKEN` and `$ANTHROPIC_AWS_WORKSPACE_ID`. This is how the Managed Agents beta's List Agents endpoint is reached on Claude Platform on AWS.

```bash
curl https://aws-external-anthropic.$AWS_REGION.api.aws/v1/agents -H 'anthropic-version: 2026-10-21' -H 'anthropic-beta: managed-agents-2026-04-01' --aws-sigv4 "aws:amz:$AWS_REGION:aws-external-anthropic" --user "$AWS_ACCESS_KEY_ID:$AWS_SECRET_ACCESS_KEY" -H "x-amz-security-token: $AWS_SESSION_TOKEN" -H "anthropic-workspace-id: $ANTHROPIC_AWS_WORKSPACE_ID"
```